A sales representative uses Claude for account research all day, pulling from Outlook and OneDrive. Tonight he is brainstorming a wedding toast and wants that one chat to leave his mail and files out entirely. Disconnecting his Microsoft account would be more than he needs. Claude's Microsoft 365 connector can be enabled or disabled for a specific conversation:

1. Click the "+" button in the lower left corner of the chat window.
2. Hover over "Connectors."
3. Find Microsoft 365 in the list and toggle it on or off.

He toggles it off for the toast conversation. The same toggle turns the connector on in a conversation where he wants Claude to reach his Microsoft 365 data. This per-chat switch differs from Tool permissions, where individual tools such as email access are turned on or off.